**Is the KMS console wizard mandatory?**

*The walkthrough I saw for Claude Platform on AWS clicks through the KMS wizard. I'd rather have something repeatable in a shell script. Is the browser required for creating the key?*

The browser is optional. One AWS CLI call creates the AWS KMS key for customer-managed encryption keys (CMEK). Save your key policy as `key-policy.json`, then run this in the AWS account that hosts your organization:

```bash
aws kms create-key \
  --region <REGION> \
  --description "Anthropic CMEK" \
  --key-usage ENCRYPT_DECRYPT \
  --policy file://key-policy.json
```

Replace `<REGION>` with the key's region, which should match the workspace's region. The output includes `KeyMetadata.Arn`, the key's ARN. Copy that value, since whoever adds the key in the Claude Console needs it.